**If `ant` isn't signing Bedrock requests with your AWS credentials**

You have AWS credentials configured, the latest `ant` CLI is calling Claude on Amazon Bedrock's `bedrock-runtime` endpoint, and you want to be sure those credentials are the ones in use. Ordinarily they are, because `ant` signs with whatever the default AWS credential chain supplies. One environment variable turns that behavior off when it is set, so look for it in your shell: `AWS_BEARER_TOKEN_BEDROCK`.